MotherDuck has a listing in the Claude marketplace, where it appears under the tagline "Get answers from your data". The integration connects AI assistants to a user's MotherDuck data warehouse. Its listing page carries an "Add to Claude" link, from which a user can add the integration to Claude.